**Briefing: where Factory runs, what it connects to and how it is bought**

*Subject.* Factory is a software engineering platform offered on the Claude Marketplace. Its agents, powered by Claude, are named Droids.

*Uses.* Factory's listing describes two kinds of use. The first is shipping end-to-end work, in which a team hands off features and fixes and Factory carries them through tested implementation. The second is automating the software development lifecycle (SDLC), which the listing describes as reaching "From planning and coding to review, incidents, and more."

*Working surfaces.* Droids can be found at work in the terminal, in the IDE (the integrated development environment where code is edited), on the web, on the desktop and in CI/CD, meaning continuous integration and delivery pipelines. Their context comes from repositories and from connected tools.

*Integrations.* The tools that can be connected include GitHub, Slack, Notion and Jira. These four are examples, and the listing signals that others exist.

*Deployment.* Under the heading "Deploy anywhere," the listing gives local deployment, cloud deployment and deployment in CI/CD as options, again with more beyond those. CI/CD thus appears in two roles, as a place where Droids operate and as a place where Factory can be deployed.

*Purchasing.* The Claude Marketplace is a channel through which Factory is available. For an organization that holds an existing Anthropic commitment, that commitment can be applied toward buying Factory there.